**Token counting applies the oversized-image rule to embedded images**

The Token counting endpoint of the Claude API treats an embedded image marked `"oversized_image": "error"` exactly as the Messages API would, rejecting it if it would be resized. Sending a block like the one below therefore tests the fit before any inference. URL and file ID images get no such test: Token counting rejects them without fetching them, and they are checked only at Messages time.

```json
{
  "type": "image",
  "source": { "type": "base64", "media_type": "image/png", "data": "..." },
  "transformations": { "oversized_image": "error" }
}
```